**Three exercises from Anthropic's Zero Trust for AI agents guide**

Anthropic's Zero Trust for AI agents guide recommends several practical exercises for teams facing AI-accelerated attackers. These three test detection, triage and capacity.

**Detection, in one afternoon.** Atomic Red Team is an open-source library of small, safe tests mapped to techniques in MITRE ATT&CK, a standard vocabulary of attacker techniques. A team runs a handful of tests and checks which ones its existing logging caught, which yields a concrete coverage map. The guide says coverage for lateral movement and credential access deserves priority, because compromised agent identities will give AI-accelerated attackers the most leverage there.

**Triage, over two weeks.** The team selects a single noisy alert rule with a known-high false positive rate and connects a frontier model to its alert stream, with read-only access to the underlying data. The model returns a structured disposition for every firing. For two weeks the team measures how often the model agrees with a human reviewer, and it expands to the next rule if that rate is tolerable. The guide advises against trying to automate the entire queue at once.

**Capacity, in a simulated bad week.** The usual tabletop exercise, a rehearsal of an incident scenario, imagines one critical CVE (a publicly catalogued vulnerability) with a working exploit arriving on a Monday. The guide's version has five arriving in the same week. It advises planning for an order-of-magnitude increase in finding volume and scaling intake, triage and remediation tracking accordingly, since a process that rests on a spreadsheet and a weekly meeting will fall behind.